**Which limit actually cuts a Claude response off?**

Two token numbers can appear in one Claude Messages API request, and only one truncates output. A reply that ends abruptly with `stop_reason: "max_tokens"` has hit `max_tokens`, the enforced limit on output tokens. A run that finishes somewhat above its planned loop total has only passed the other number, which is advisory. Claude Sonnet 5.5 and the other supported models might now and then overshoot it in order to complete an action that would be worse to abandon. That soft number is the task budget, set in `output_config.task_budget` and available in beta with the `task-budgets-2026-03-13` header.